Fallback credit recovery on Claude Platform is a sequence of three retries on another model after a refusal, where a 400 error moves code to the next one. First, continue the partial response and send the refusal's credit token. Second, resend the original request with the token. Third, resend the original request with no token. The third retry is skipped when server tools have run. Fallback credit is a beta feature that uses the header `fallback-credit-2026-07-01`.